**PDF processing, page by page**

PDF processing in the Claude API starts with extraction, which yields two things per page. The system converts the page into an image, and it pulls out the page's text and supplies that text alongside the image. The model therefore gets the document as a combination of text and images. All active Claude models, `claude-opus-5-6` among them, support PDF processing.